On the `daily-production-report` floor schematic in the Claude for Manufacturing plugin, the thresholds colour OEE (overall equipment effectiveness) only. They never recolour a down machine, a machine with no data or an unconfirmed mapping. A machine that is currently down is always poor, whatever its OEE for the day. An ongoing outage has a null duration, so it is drawn with its start time, as in "down since 02:20", and never as "down 0 min".